**Is the EFS opt-in mandatory for every Google-managed project that wants the Cyber Verification Program, or is there an exception?**

There is one exception. On Claude Models on Google Cloud (Google managed), a project can skip opting in to Enterprise Frontier Safeguards (EFS, in beta) when the organization holds a data retention exemption that covers the Cyber Verification Program. That exemption is Anthropic's authorization to use Claude Fable or Claude Mythos models under Legacy ZDR, and your Anthropic account team can confirm whether yours includes the program. Organizations without a covering exemption follow the EFS route: set up buckets, then opt the project in, using the account team's setup guide.